Turning on package manager access or MCP server access in a `limited` Claude Managed Agents (beta) environment gives web search and web fetch no additional hosts. Those two switches are `allow_package_managers` and `allow_mcp_servers`. To let sandbox code send any kind of request to a particular host, apart from Go's module services, name the host in the remaining one of the environment's three networking settings, `allowed_hosts`.